**`/contact_center/business_hours` in the Zoom Contact Center API**

This path belongs to the Operating Hours tag, one of the API's endpoint groups. GET on it lists business hours and POST creates them. Adding a `{businessHourId}` gives the path for getting, updating and deleting particular business hours with GET, PATCH and DELETE. The Zoom plugin in Anthropic's knowledge-work-plugins repository gives each operation ID:

```
GET    /contact_center/business_hours                    listBusinessHours
POST   /contact_center/business_hours                    businessHourCreate
GET    /contact_center/business_hours/{businessHourId}   getABusinessHour
PATCH  /contact_center/business_hours/{businessHourId}   businessHourUpdate
DELETE /contact_center/business_hours/{businessHourId}   businessHourDelete
```